`_meta['io.modelcontextprotocol/serverInfo']` holds the name and version of the server software in a `DiscoverResult`, the result of `server/discover` in Model Context Protocol (MCP) specification version 2026-07-28. Servers SHOULD include it. The value is self-reported, and the protocol does not verify it. It is intended for display, logging and debugging, so clients SHOULD NOT change their behavior because of it and SHOULD NOT rely on it for security decisions.

```json
"_meta": {
  "io.modelcontextprotocol/serverInfo": {
    "name": "ExampleServer",
    "version": "1.0.0"
  }
}
```